The option to create a Claude profile, labeled "Create Claude profile" in the menu under your initials or name at claude.ai, doesn't appear for every account. If it's missing, or you see that your account can't choose a username right now, your plan or an organization you belong to may not support usernames. If you're asked to switch to your personal account, switch and try again. Claude profiles and usernames are in beta on Ultra plans.